**Recording a turn that left nothing complete behind**

Sometimes Claude's turn on a message thread stops before a single block is complete, and the application moves on without resuming it. What goes into the locally saved history for that turn? The entry is kept, not removed: the role is `assistant` and `content` is empty. This is the Claude API rule for an application's own copy of a thread conversation under Resumable Messages, the beta feature for pausing and continuing turns.